The Claude Tag API, in beta for Claude Enterprise organizations only, manages the credentials in Claude Tag Bundles that let Claude call outside services from Slack, with two limits on changes. One applies per organization: those with restricted changes, a group that includes organizations storing data outside the US, can't add or update credentials. The other applies per Bundle: some Bundles change only in claude.ai, among them the Bundle that an on-call setup attaches.